**I keep Cedar policies in my repo and I'm also starting to build with Managed Agents. Does Claude Code help with either one?**

Version 2.1.97 of Claude Code (April 8, 2026) touched both. It added syntax highlighting for Cedar policy files, covering the `.cedar` and `.cedarpolicy` extensions. It also updated the `/claude-api` skill so that it covers Managed Agents alongside the Claude API, which makes `/claude-api` the skill to use for your Managed Agents work. The skill update appeared again in the notes for 2.1.98 on April 9, 2026.